**Onboarding note for a new engineer on our Claude API agent**

Welcome to the team. Before you touch the tool code, learn where each Anthropic-provided tool executes, because that tells you which work is ours.

Three tools are client-side: bash, text editor and memory. Code execution and web search / fetch are server-side. Computer use is the exception that can be either. For the client-side group, Anthropic fixes the tool's name, its schema and the way Claude uses it, and offers reference implementations. Our harness, the code that receives Claude's tool calls, still has to perform each action. The server-side group asks much less of us: we list the tool in `tools`, and it runs wholly on Anthropic infrastructure.

New people often mix up bash and code execution, since both let Claude run things. Ask who does the running. With the bash tool, Claude produces a shell command and our harness executes it. With the code execution tool, the code runs in a container that Anthropic hosts, and nothing executes on the client side. A bug in how a bash command was launched is therefore a bug in our harness.

Memory is the other common surprise. The memory tool lets Claude save context across sessions by reading from and writing to a `/memories` directory. Declaring the tool does not give us storage. It is a client-side tool, so the backend behind that directory is something we implement. If Claude's notes from one session are missing in the next, start with our storage code.